**"plugin eval is currently unavailable" in Claude Code**

The message "plugin eval is currently unavailable" appears when `claude plugin eval`, Claude Code's command for testing a plugin against scored cases, has been switched off by Anthropic on the server side. No local setting or change on the user's machine can turn it back on. The recommended response is to run `claude update` and try the command again later in a fresh session.

```bash
claude update
```